A sales engineer named Tomás remembers Claude finding little pictograms for his slides some time ago. Now it no longer looks them up, while a friend at another company says that it still works for her. Tomás is about to reinstall the add-in.

The difference lies in how each company deployed Claude for M365. His employer runs a third-party platform deployment, in which the add-in uses the organization's own Vertex AI, Bedrock, Azure, or gateway endpoint. Icon search in PowerPoint, where Claude searches Microsoft's icon library, is not available in those deployments.

His memory is still accurate, because earlier versions of the add-in offered icon search on third-party platforms too. The feature remains for users with a Claude account sign-in, whose search words go through Anthropic's server at `pivot.claude.ai` to Microsoft's icon service.